`status: "invalid"` is the result from `mcp_oauth_validate` that calls for the end user's involvement. In Claude Managed Agents (beta), `mcp_oauth_validate` examines an `mcp_oauth` credential, meaning the OAuth tokens a vault stores for an MCP server, after a refresh failure. An `invalid` result has two possible causes: the grant is gone, or the OAuth server answered the refresh attempt with a 4xx rejection. In both cases, prompt the end user to re-authorize.